**Can I just run the commands from Claude's bash tool on my dev machine?**

*It's a side project, and the Claude API is the one writing the commands, so I was going to hand them straight to my normal shell. Anything I should set up first?*

Yes. Treat each `command` from the bash tool (`bash_20250124`) as untrusted model output. Your code is what executes it, so the safeguards have to be in your code and environment:

- Run commands in an isolated environment: a container, a virtual machine or a restricted user.
- Set timeouts on execution.
- Set resource limits.
- Log every command.

Also restrict which executables can run with an allowlist, and reject shell operators such as `&&` and `|`. Anthropic hosts no sandbox for this tool.